AWS Signature Version 4 (SigV4) is the authentication method for a Create External Key request (beta, `POST /v1/organizations/external_keys`) on Claude Platform on AWS. It takes the place of the `Authorization: Bearer $ANTHROPIC_API_KEY` header that the same request carries on `api.anthropic.com`. With curl, two options do the signing: `--aws-sigv4` names the region and service, and `--user` supplies the AWS access key ID and secret access key, separated by a colon.

```bash
--aws-sigv4 "aws:amz:$AWS_REGION:aws-external-anthropic" \
--user "$AWS_ACCESS_KEY_ID:$AWS_SECRET_ACCESS_KEY"
```